**Serving keyboard and assistive technology users in Claude**

Someone who navigates by keyboard should be able to operate an interface embedded in a Claude conversation, and someone who can't see a chart or image in it should get a text alternative. Colors need strong contrast, with WCAG AA as the lowest acceptable level. Trying the interface with assistive technologies is part of the developer's testing. Together these points make up the accessibility requirement for MCP Apps, under which everyone must be able to use the app.